Code `slack_channel_enabled` arrives with status `400` when a client of the Claude Tag API (beta, Claude Enterprise organizations only) tries to remove a Slack channel whose own or inherited setting turns Claude on. Its message spells out the fix:

```text
id: Claude is on in this channel; set `enabled` to false on the channel and then remove it
```

Turn Claude off in the channel first, and send the removal afterward. Organizations under a restricted compliance configuration, such as zero data retention, are the exception: they can remove a channel while Claude is on in it.